**Q: To check on a Claude Message Batch later, I pass one of my `custom_id` values to `retrieve()`, correct? I'm on the Python SDK.**

No, those are two separate identifiers. A `custom_id` is the label you give one request inside the batch. The batch as a whole has its own ID, found on the object that `client.messages.batches.create(requests=requests)` returns. That value, `batch.id`, is the argument for all three follow-up calls in the Message Batches API:

```python
batch = client.messages.batches.create(requests=requests)
print(f"Created batch: {batch.id}")

batch = client.messages.batches.retrieve(batch.id)    # current status
results = client.messages.batches.results(batch.id)   # once it has ended
# to stop it instead:
# client.messages.batches.cancel(batch.id)
```

Your `custom_id` values come back into play when you iterate over the results, where each item carries `result.custom_id`.